**Q: Someone told me the code execution tool launched with 50 free hours a month. Is that how Anthropic priced it?**

The number is right, but the period is wrong. At its May 22, 2025 announcement, the code execution tool on the Anthropic API gave organizations 50 free hours of usage per day, not per month. Beyond those 50 daily hours, additional usage cost $0.05 per hour per container. The free allowance was stated for organizations, and the charge for extra usage was counted per container. The tool, which lets Claude run Python code in a sandboxed environment, was in public beta at the time.